Two teammates compare notes on the same cleanup command. In Lena's session it was settled without a question to her, while Omar was asked to approve it:

```bash
rm -rf "$DIR"/*
```

Claude Code can't check this target in advance, and it treats the command as a critical-path removal, a class of dangerous deletes with its own handling. In certain `auto` mode sessions, the classifier, a model that reviews actions instead of the user, can approve or block some of these `rm` commands. That would explain Lena's session.

When the classifier doesn't decide, the permission mode sets the default. For example, `default` (Manual) and `acceptEdits` ask for approval and `dontAsk` denies the command. In some permission modes, an ask rule or a `PermissionRequest` hook can change those defaults, so the teammates should compare their modes, rules, and hooks.